`zoom-mcp` is one of the MCP server connectors bundled with the Zoom Plugin for Claude, a plugin for planning, building, and debugging Zoom integrations. Its endpoint is `https://mcp-us.zoom.us/mcp/zoom/streamable`. The connector is used for Zoom-hosted MCP workflows involving meetings, recordings, summaries, and meeting assets, while the plugin's other two connectors cover Zoom Docs and Whiteboard.